**Endpoint and headers for submitting a Zoom Scribe batch job?**

In the scribe example of the partner-built Zoom plugin for Claude (anthropics/knowledge-work-plugins), the job goes in as a POST to `https://api.zoom.us/v2/aiservices/scribe/jobs`. Two headers are sent: a bearer token in `Authorization` and a JSON content type. The start of the example's curl command looks like this, with the body following after `-d`:

```bash
curl -X POST https://api.zoom.us/v2/aiservices/scribe/jobs \
  -H "Authorization: Bearer $TOKEN" \
  -H "Content-Type: application/json"
```

The JSON body has four top-level objects: `input`, `output`, `config` and `notifications`. In the example they hold the audio location, the transcript destination, the transcription settings and the webhook details, in that order.